**The per-round spend check**

The spend check applies to eval hill-climbing on a Claude-powered app whenever cost is a guardrail. Every round, cumulative spend is recomputed from the `results.jsonl` files, billed usage on failed attempts in `errors.jsonl` is added, and the sum is compared with the ceiling set during planning. If the ceiling is about to be exceeded, the user is asked first. The ceiling is not an automatic stop either: when the test score is clearly still climbing, the user is offered the option to continue.